Claude Sonnet 5 needs 354 tokens for the Claude API's automatically included tool use system prompt when `tool_choice` is `auto` or `none`, and 474 tokens when it is `any` or `tool`. Claude Opus 5 and Claude Haiku 5.5 need less: 286 tokens in the first case and 406 in the second. All of these counts presume a request with at least one tool, and they do not cover the `tools` parameter or the `tool_use` and `tool_result` content blocks.